Not every ZDR-eligible customer qualifies through Anthropic's eligibility list; some meet zero data retention (ZDR) criteria that Anthropic approved in writing. The mark on their user profile omits any `elst_` ID and uses the `policy` type, as in this Python SDK call with the required beta. Organizations that must name a list version receive a `400` error for this value.

```python
client = anthropic.Anthropic()

profile = client.beta.user_profiles.update(
    "uprof_011CZkZCu8hGbp5mYRQgUmz9",
    policy_attestations={"efs_edc_20261119": {"type": "policy"}},
    betas=["platform-efs-attestation-2026-11-05"],
)
```